**Reviewer's checklist for drug protocols from the clinical-trial-protocol skill**

A drug protocol drafted with the clinical-trial-protocol skill, from Anthropic's anthropics/healthcare repository, can be checked against what its Step 3 subskill instructs Claude to include. The README describes the output as a preliminary protocol that requires professional consultation.

**Accompanying medications (Section 6.1)**
- Does every required pre-medication show its drug name, dose, route and timing relative to the study intervention?
- Is a rationale given for each, such as preventing infusion reactions or nausea? The skill's examples are antihistamines, antipyretics, antiemetics and corticosteroids.
- Are supportive care medications listed with criteria for use? These include the growth factors G-CSF and erythropoietin, along with antiviral, antifungal or PCP prophylaxis.

**General principles (Section 6.2, where dose modifications are required)**
- Is it stated when to hold the intervention, typically for Grade 3-4 toxicities?
- Is a maximum hold duration specified, as in "Hold up to 4 weeks for toxicity resolution"?
- Are the allowed number of reduction levels and the permanent discontinuation criteria present?
- Does a re-escalation policy appear? Typically the dose is not increased after a reduction.

**Toxicity tables (Section 6.2)**
- Are there 3-5 tables, one per major toxicity category relevant to the intervention? The templates cover hematologic, hepatic, renal and intervention-specific toxicity.
- Does the intervention-specific table match the therapy? Immunotherapy calls for immune-related pneumonitis, colitis/diarrhea, hepatitis, endocrinopathies (thyroid, pituitary, adrenal) and dermatitis, with prednisone 1-2 mg/kg/day, a taper schedule and resumption criteria.
- For chemotherapy, are peripheral neuropathy, ototoxicity, cardiotoxicity (with LVEF thresholds) and mucositis/stomatitis addressed?
- For targeted therapy, are rash, diarrhea, hypertension, hand-foot syndrome and target-specific toxicities addressed?